"How do I tell it which day to check, and can I ask about just one mismatch afterwards?" The question comes from a reconciliation team lead whose ledger-matching agent is deployed but has not yet run.

A session of the GL Reconciler managed-agent template, from Anthropic's anthropics/financial-services repository, is driven by steering events, the messages sent to the agent to direct its work. The first event gives two things: a trade date and a list of asset classes. The agent then looks for breaks, which are disagreements between the general ledger and the subledger, within that scope. If the team lead wants a second look at one item, a follow-up event can re-trace a single break. Examples of these events are in the template's `steering-examples.json` file.